# `node --check server.mjs`

`node --check server.mjs` tests whether a JavaScript MCP server file parses, which makes it a way to catch typos after editing. The MCP Apps quickstart for Claude runs it once the UI resource and the tool link have been added to `server.mjs`; an MCP App is interactive UI that the server renders inside a Claude conversation. The command prints nothing when the file parses.

```bash
node --check server.mjs
```